`POST /v1/organizations/federation_rules/{federation_rule_id}/workspaces`, the Claude API's beta Add Federation Rule Workspace endpoint, works within a single organization. The workload identity federation rule given by `federation_rule_id` must belong to the caller's organization, and so must the workspace given by `workspace_id`. Both conditions have to hold for the rule to be enabled for that workspace, in addition to the caller holding an OAuth access token with the `org:admin` scope.